**What do I search for to install Claude on Android?**

*Total beginner here. What exactly should I type into the Play Store to get Claude, and what do I press after that?*

Type "Claude by Anthropic" into the Play Store's search. The whole process for installing Claude for Android takes three steps:

1. Open the Play Store on your Android device.
2. Search for "Claude by Anthropic."
3. On the app listing, click "Install," which starts the download.

The app supports Android 8.0 Oreo and above, so check your version first if your device is old. A search that finds nothing can mean that your region, device, or Android version isn't supported.